An IT administrator at a publishing house has a terminal open, an Anthropic API key in the environment variable `ANTHROPIC_API_KEY`, and a manager asking whether the Compliance API is active for their organization. He wants a single command, not a project with an SDK.

One curl request to the Claude API's Get Compliance Settings endpoint is enough. It retrieves the organization's Compliance Settings, of which each organization has exactly one, so the URL needs no identifier:

```bash
curl https://api.anthropic.com/v1/organizations/compliance_settings \
    -H 'anthropic-version: 2026-10-21' \
    -H "Authorization: Bearer $ANTHROPIC_API_KEY"
```

The key travels in the `Authorization` header as a bearer token, and the `anthropic-version` header is optional. In the JSON that comes back, the `type` inside `state` reads `"enabled"` or `"disabled"`, which is the answer his manager wants.